**With fallback configured, I deleted the branch that handles `stop_reason` of `refusal` in our structured outputs pipeline. It's dead code now, yes?**

Put it back. A Claude API request that carries a schema, as with structured outputs and strict tool use, can get a refusal with no fallback attempt. Fallback normally sends a request that a safety classifier declined to another model, but having it configured doesn't guarantee that retry for schema requests. The refusal arrives with HTTP status 200 and either no answer or part of one, so a parser that reads the content first may receive empty or incomplete output. Check `stop_reason` before parsing, discard partial output on a refusal, and log the refusal in a count separate from your error rate.